**Id discovery commands in QuickDesign's Deploy Meta**

`quickdesign meta accounts`, `quickdesign meta pages` and `quickdesign meta pixels` are the QuickDesign CLI commands run before publishing ads to Meta. The first returns the `ad_account_id`, which has the form `act_…`. The second returns the `page_id`, which publishing requires. The third is optional and takes an account. Designs to publish come from the user's library through `quickdesign design list`.

```bash
quickdesign meta accounts --human
quickdesign meta pages --human
quickdesign meta pixels --account act_X
quickdesign design list --limit 20
```